**Working on local code without a terminal**

Someone who wants Claude to edit the code in a folder on their own machine, and who prefers to check those edits in a window rather than at a command line, can do both from a graphical app. Claude handles the coding work and the person reviews what changed. This graphical form of Claude Code ships in the Claude desktop app, under the sidebar tab labeled **Code**, for subscribers on Pro, Max, Ultra, Team, or Enterprise plans.